**`completion.hasMore` in an MCP `CompleteResult`**

`completion.hasMore` is an optional boolean in the `CompleteResult` that a Model Context Protocol (MCP) server returns for a `completion/complete` request (schema version 2026-07-28). It indicates whether additional completion options exist beyond those provided in the current response, and it works even if the exact total is unknown. A value of `false` says nothing further is available:

```json
{
  "resultType": "complete",
  "completion": { "values": ["flask"], "total": 1, "hasMore": false }
}
```